**Reviewing a target's workforce and environmental exposure**

To understand a target company's people, a diligence team looks at headcount trends and the org chart, benchmarks compensation, reviews benefits and pension obligations, weighs the risk of losing key employees, assesses culture and reads union/labor agreements. Where applicable, it also examines environmental liabilities, the history of regulatory compliance, and ESG (environmental, social and governance) risks and opportunities. These two sets of items are the HR / People and Environmental / ESG workstreams in dd-checklist, a private-equity skill in Anthropic's GitHub repository anthropics/financial-services.